**Q: I'm writing a parser for the call that lists RBAC groups in Claude Enterprise. Does it return a bare JSON array of groups?**

No, the body is an object that wraps the array. A response from the Claude API's List RBAC Groups endpoint, `GET /v1/organizations/rbac_groups`, has three top-level fields:

- `data`: an array of `RBACGroup` objects, which are the groups on this page.
- `has_more`: a boolean.
- `next_page`: a string or null.

Read the groups from `data`. The other two fields support pagination: `has_more` says whether further results exist in the requested page direction, and `next_page` is the token for fetching the next page. Type `next_page` as nullable in your parser. The RBAC Groups API is open to Claude Enterprise organizations only.